Before committing to a native Windows app for virtual conferences, a product manager at an events company wants to know how much of a Zoom meeting her engineers could drive from code. Her list includes polls, audience questions, small-group rooms and captions. According to the partner-built Zoom plugin's Windows Meeting SDK skill, the Zoom Meeting SDK for Windows has 35+ feature controllers, the objects through which an app uses each meeting feature. The skill names audio, video, chat, recording, participants, screen sharing, breakout rooms, webinars, Q&A, polling, whiteboard, captions and AI companion, and indicates that there are more. Every item on her list appears among those named. Her engineers get a controller from the meeting service, as in `meetingService->GetMeetingChatController()`, and the skill says that one universal pattern works for all of these features.